**Upsert keyed on email after Sign in with Claude: fine or not?**

Not unless it follows every account-linking rule, and the same limit applies to an authentication library that links accounts by email. In this beta service, you look up by the ID token's `sub` claim first. For a new `sub`, you search by email and confirm each match exactly: lowercase only A to Z, and keep dots and `+` suffixes. With no match, present your privacy policy and terms before creating an account. With a match and `email_verified` set to `true`, use that account. With a match and `email_verified` absent, make the user log in to that account once, even if the browser is already logged in, and don't link a different account.